`disableFeatureDiscovery` is a Claude Desktop managed configuration key that took on more work in v20.10192.0, dated 2026-12-29. Setting it to `true` began to also skip two parts of a new user's first start: the question about the user's role, and the guided setup that comes after that question. This was a change to an existing key, on top of its earlier effects.